**When a supported server tool may still fail**

A web search request on the Claude API can be rejected even though the model supports web search, because an organization's admin may have turned it off. Tool versions are a second limit: a true flag means one or more versions of web search or code execution work, with no promise about all of them. The overall flag turns true if either tool is supported. These flags appear in the beta `GET /v1/models` response as `web_search`, `code_execution` and `supported` under `capabilities.server_tools`.